**Streaming requirement for a Claude Code LLM gateway**

Streaming is one of the requirements an LLM gateway must meet to serve Claude Code. The gateway passes server-sent events, the incremental messages of a streamed response, through to Claude Code as they arrive. Keep-alive pings are part of what must pass through, so the gateway cannot strip them. Buffering the whole response before sending it on does not meet the requirement, whichever product provides the gateway.